Before initializing the Zoom Meeting SDK for Web, an app can find out which browser it is running in and warn the user. The `zoom-meeting-sdk-web` skill in the partner-built Zoom plugin shows the alert "For best experience, use Chrome or Firefox" when both the `isChrome` and `isFirefox` flags on `browserInfo` are not true. That `browserInfo` object is part of what `ZoomMtg.checkSystemRequirements()` returns:

```javascript
const requirements = ZoomMtg.checkSystemRequirements();
if (!requirements.browserInfo.isChrome && !requirements.browserInfo.isFirefox) {
  alert('For best experience, use Chrome or Firefox');
}
```